**I just installed the Apollo plugin in Claude Code. Do I have to learn some filter syntax to use the prospecting command, or can I type what I want?**

You can type what you want. The `/apollo:prospect` skill is user-invocable, meaning you call it yourself, and whatever follows the command becomes its argument (`$ARGUMENTS`): a plain description of your ideal customer. Two of the skill's own examples show the range:

```
/apollo:prospect VP of Engineering at Series B+ SaaS companies in the US, 200-1000 employees
/apollo:prospect SDR leaders at companies using Salesforce and Outreach
```

The first names a role, funding stage, industry, country and headcount. The second names a role and the tools that the target companies use.